**Q: Since the Claude 4 Invite Contest drew names daily, did winners hear the same day? And did they have to do anything to collect?**

Notification came later. Although 10 winners were randomly selected each day, winners of the Claude 4 Invite Contest were told by email after the contest period ended. That email included instructions on how to claim the reward of four months of the Max plan.

Action was required, and there was a deadline: winners had to respond with the requested information within 72 hours. One group had an extra step as well. iOS users needed to cancel their App Store subscription first so that the free month credits could be applied.